`Anthropic::MessageParam.new` still works in v2 of the Claude API Ruby SDK (API version `2026-10-21`) and returns an instance of the class for the given role. It accepts keywords only, so a hash must be splatted. A missing `role:`, or a role other than user, assistant or system, raises an `ArgumentError`. The role's class can also be instantiated directly, with no `role:`.

```ruby
Anthropic::MessageParam.new(role: :user, content: "Hello, Claude")
Anthropic::MessageParam.new(**hash)
Anthropic::UserMessageParam.new(content: "Hello, Claude")
```